Signing in with Claude, the option that lets people sign up with their Claude account while adding an MCP connector, is a Beta Service. That means it is prerelease software, provided under the developer's agreement with Anthropic, such as the Commercial Terms of Service, and under the Service Specific Terms. Its endpoints, parameters and behavior can change during the beta, and it might not be suitable for production use.